With `read:members`, an Enterprise Admin API key can list members and invites, look up individual ones, and read roles along with their permissions. Its counterpart in Admin API user management, `write:members`, makes changes: it alters a member's role, removes a member, creates or withdraws an invite, and signs a member out everywhere. That sign-out action is in beta. Holding `write:members` doesn't open the read endpoints, so a key that does both needs the two scopes.